A team that wants MCP (Model Context Protocol) events to flow through Kafka for high availability places an MCP proxy in the middle. The proxy subscribes using any of the three delivery modes (poll, push or webhook), writes each event into Kafka, and the consuming client uses Kafka's own client to read. The same pattern applies to SQS, MQTT, Pub/Sub and others. The proxy is needed because SEP-3415, the Events extension (created 2026-10-05), stays transport-agnostic and specifies no message queue bindings.